**`follow_redirects`, aiohttp and file upload requests in the Python client**

`follow_redirects` was added as a request option to the Anthropic Python SDK's client in version 0.53.0, released on 2025-06-09. Two more client features followed that summer. Version 0.55.0, released on 2025-06-23, added support for aiohttp. Version 0.61.0, released on 2025-08-05, added support for file upload requests. All three were changes to the SDK's client.